A farm cooperative's portal caches plugin records and refreshes one only when its modification time moves. Members noticed that access changes and scan verdicts never appeared. In the Claude Enterprise Plugins API, a plugin's `updated_at` tracks a limited set of events. It changes when the served version (the one members get) changes, when the plugin becomes pinned, and normally when a new version is stored. A waiting version is the exception: it moves the timestamp when it becomes the served version, not necessarily when it is stored. Installation settings, shares, and a change to `content_scan` alone leave it untouched. The portal should page through the full `GET /v1/organizations/plugins` list on each run, compare `content_scan` and `latest_version_id` with the cached values, and read installation settings and shares directly.